**Alphabetizing `tools` in a refactor: will open conversations lose their thinking?**

They won't. The Claude API's preserved-thinking prefix check confirms that the conversation before a replayed `thinking` block hasn't changed, and it treats tools as a set keyed by name. Position in the array is ignored, so these two lists match:

```json
[{"name": "search", "description": "Search notes", "input_schema": {"type": "object"}},
 {"name": "export", "description": "Export a note", "input_schema": {"type": "object"}}]
```

```json
[{"name": "export", "description": "Export a note", "input_schema": {"type": "object"}},
 {"name": "search", "description": "Search notes", "input_schema": {"type": "object"}}]
```

This holds only while the tools themselves are unchanged. Keep the refactor to ordering, and don't touch names, descriptions or schemas in the same commit, since the allowance for reordering doesn't cover those edits.